A developer building an event-logistics planner runs Claude Sonnet 5 as the main model and picks Claude Opus 5.6 to give it planning guidance. The two models are a valid pair, yet the request returns `400 invalid_request_error`.

The planner uses the Claude API's advisor tool (beta), where the request's model (the executor) consults a higher-intelligence model (the advisor). An invalid pairing is one cause of this error. Another is an advisor model that requires data retention, as Claude Opus 5.6 does, when the organization doesn't meet that requirement. This developer's organization doesn't.

An organization in that position should use `claude-opus-5-5` as the advisor, which is also valid for a `claude-sonnet-5` executor:

```json
{
  "type": "advisor_20260301",
  "name": "advisor",
  "model": "claude-opus-5-5"
}
```